A threat-hunting chat tool is getting a gradual rollout of Claude Mythos 5.2, with a rollback switch to Claude Mythos 5.1. Its developer, whose organization is verified for Claude Mythos access, asks what happens to an analyst's open session when the switch flips either way.

The answer depends on direction, because of thinking blocks, the parts of a response that carry the model's reasoning.

Going forward, nothing is lost. Claude Mythos 5.2 reads Claude Mythos 5.1's thinking blocks, so a conversation that moves from `claude-mythos-5-1` onto `claude-mythos-5-2` keeps its earlier reasoning.

Rolling back loses reasoning without any failure. Claude Mythos 5.1 can't read Claude Mythos 5.2's blocks, so the API drops them and the request succeeds. An error alert won't flag the rollback's effect, and Claude Mythos 5.1 continues the session without what Claude Mythos 5.2 had reasoned.